Before editing a pin in `pyproject.toml` or a requirements file, confirm that the target release of the Claude API's Python SDK really exists, since a pin on an unpublished version is uninstallable. One way is to run `curl -s https://pypi.org/pypi/anthropic/json` and read the `releases` keys in the response. The other is a single command that lists the published versions of the `anthropic` package:

```bash
pip index versions anthropic
```